Setting a company's product beside its rivals feature by feature calls for a grid in which each product gets a column and each feature gets a row, grouped under a heading row for its capability area. A shortened example:

```
| Capability Area | Our Product | Competitor A | Competitor B |
|---|---|---|---|
| [Area 1] | | | |
|   [Feature 1] | Strong | Adequate | Absent |
|   [Feature 2] | Adequate | Strong | Weak |
```

The cells carry ratings like Strong, Adequate, Weak and Absent. This layout is the comparison matrix template supplied by the competitive-brief skill in Anthropic's product-management plugin.